**Handover note: the Claude Mythos 5.1 deployment**

You are taking over a service that calls Claude Mythos 5.1, so here is what is unusual about it.

Access depends on our organization's standing. Anthropic offers this model only to organizations verified through its verification programs, the Cyber Verification Program being one example. A sister company or new partner that wants it has to apply to whichever program covers its use case. Technically there is nothing exotic to learn: Claude Mythos 5.1 and Claude Fable 5.1 are one model, with identical specifications and identical prices.

The identifier changes with the platform, and only the two Amazon Bedrock variants carry a prefix:

| Where the request goes | Model ID |
| :-- | :-- |
| Claude API | `claude-mythos-5-1` |
| Microsoft Foundry | `claude-mythos-5-1` |
| Claude Models on Google Cloud (Google managed) | `claude-mythos-5-1` |
| Claude Models on Google Cloud (Anthropic managed) | `claude-mythos-5-1` |
| Amazon Bedrock | `anthropic.claude-mythos-5-1` |
| Amazon Bedrock (bedrock-runtime) | `global.anthropic.claude-mythos-5-1` |

For your calendar: the model came out on September 1, 2026, its status is Active (verification required), and retirement will come no sooner than September 1, 2027. That second date is the earliest possible retirement, not a scheduled shutdown.

You also inherit an upgrade. The current Mythos model is Claude Mythos 5.2, so we are one version behind. Anthropic publishes a migration guide that sets out what changes between Claude Mythos 5.1 and Claude Mythos 5.2; read it before you estimate that work.